Nadia, a foreign-trained lawyer preparing for a bar exam, finished ten practice questions last night and wants to find where the results were saved. She isn't sure whether she ever set up a plan.

Where the `session` skill of the law-student plugin (in Anthropic's claude-for-legal repository) writes results depends on whether the student has a study plan file. If `study-plan.yaml` exists, the skill appends the results at the end of the session to its `session_history`, following the schema defined in the plugin's `study-plan` skill. If that file does not exist, the results go to a separate file:

```
~/.claude/plugins/config/claude-for-legal/law-student/session-history.yaml
```

Nadia should look for `study-plan.yaml` in that same folder first. If it wasn't there when the session ended, her results are in `session-history.yaml`.